**Subdirectory CLAUDE.md files in Claude Code**

`CLAUDE.md` and `CLAUDE.local.md` files in subdirectories under the working directory are instruction files that Claude Code discovers but does not load at launch. Each one loads once Claude reads, writes, or edits another file in that subdirectory. Reading isn't limited to a dedicated tool: viewing a file with a Bash command that counts as a read, such as `cat` or `head` on a single file, triggers the load as well.